**`using` directives in Anthropic's C# tool runner example**

`System.Text.Json`, `Anthropic`, `Anthropic.Helpers.Beta` and `Anthropic.Models.Beta.Messages` are the four namespaces imported by Anthropic's example program for the Claude C# SDK's tool runner, the beta helper that runs tools and manages the request/response cycle. Three alias directives follow them. Two point `MessageCreateParams` and `InputSchema` at the beta messages namespace, while the third points `Model` at `Anthropic.Models.Messages.Model`.

```csharp
using System.Text.Json;
using Anthropic;
using Anthropic.Helpers.Beta;
using Anthropic.Models.Beta.Messages;
using MessageCreateParams = Anthropic.Models.Beta.Messages.MessageCreateParams;
using InputSchema = Anthropic.Models.Beta.Messages.InputSchema;
using Model = Anthropic.Models.Messages.Model;
```